**Q: We'd rather keep everything for one agent together than spread it over `environments/`, `vaults/` and `deployments/`. Does `ant apply` insist on folders by type?**

No. The Anthropic CLI's `ant apply` also accepts one directory per agent for Claude Managed Agents resources. Put `agent.md` in `agents/<agent-name>/` and place its companions beside it:

```
agents/summarizer/agent.md
agents/summarizer/environment.yaml
agents/summarizer/vault.yaml
agents/summarizer/deployment-nightly.yaml
```

Deployment files follow the pattern `deployment-<name>.yaml`. A file named for its kind alone, such as `agent.md` or `environment.yaml`, takes the directory's name, which is `summarizer` here.

Give `vault.yaml` one extra line, `type: vault`. A vault is the container for credentials, and outside `vaults/` its filename is not enough to identify it.